Every morning Daniel opens the MCP Inspector in a browser and clicks through his server's tools to confirm they still appear. He wants a shell script to do it.

The Inspector's whole scripting surface belongs to its CLI client, selected with `--cli` as the first argument to the `mcp-inspector` launcher:

```bash
mcp-inspector --cli node build/index.js --method tools/list
```

The CLI-only flags that choose what to invoke are `--method`, `--tool-name`, `--tool-arg`, `--tool-args-json`, `--uri`, `--cursor`, `--prompt-name`, `--prompt-args`, `--event-name`, `--event-arg`, `--log-level`, `--metadata`, `--tool-metadata` and `--rename`.

The web and TUI clients don't define them. Because web is the launcher's default, leaving out `--cli` sends the arguments to a client that doesn't own `--method`. Daniel can print the CLI's help with `mcp-inspector --cli --help`.